**Q: I assumed Anthropic's equity research plugin only reads earnings call transcripts and leaves the model and the write-up to me. Is that the extent of it?**

It goes further than that. Parsing earnings transcripts is one of three tasks Anthropic lists for its equity research plugin. The plugin also covers updating financial models with new guidance and drafting research notes. Anthropic describes its purpose as accelerating research workflows. Equity research is one of the five Anthropic-built finance plugins for Cowork introduced in the "Cowork and plugins for finance" announcement, and it is available in Anthropic's public finance plugin repository alongside the other four.